**I've got my MCP tool pinging progress every 30 seconds until a job finishes. If the job hangs, Claude Code's timeout will catch it, right?**

It won't. Claude Code's idle timeout measures only how long a tool goes without sending a progress update, and every update sends the timer back to zero. If the work never finishes, your loop keeps reporting and Claude Code could wait for hours. Give the tool its own maximum time to wait. This MCP Python SDK loop uses 20 minutes as an example value:

```python
import asyncio

# Inside an async def tool with a ctx: Context parameter:
await start_install(version)
seconds = 0
while not await install_finished():
    if seconds >= 1200:  # the tool's own maximum wait
        return "The installation didn't finish within 20 minutes."
    await asyncio.sleep(30)
    seconds += 30
    await ctx.report_progress(seconds)
```